**Is there anything in Anthropic's plugin repos that helps Claude with Zoom video inside a Unity app?**

Yes. The anthropics/knowledge-work-plugins GitHub repository includes a partner-built Zoom plugin, a Claude plugin for planning, building, and debugging Zoom integrations. One of its skills is named `zoom-video-sdk-unity`, and it lives at this path:

```
partner-built/zoom-plugin/skills/video-sdk/unity/SKILL.md
```

The skill covers Zoom Video SDK for Unity wrapper integrations. Its stated purpose is to be used when building Unity apps that integrate the Zoom Video SDK wrapper APIs. The `SKILL.md` file itself is short: it describes when the skill applies and then links to further files on concepts, examples, scenarios, references, and troubleshooting.